A household whose allocation is in band across every sleeve has no proposed book to compare against, so Claude is told to skip both the offer and the run of a performance comparison. The same holds when the advisor requested analysis only, or when the analytics step (Step 2b) never ran. That last condition lifts if the advisor later agrees to saving the portfolio, because Step 2b then runs first. These exclusions apply to Step 4b of portfolio-rebalance-review, a skill in Claude for Financial Advisors.